**The work item `secret` in self-hosted Claude Managed Agents**

The `secret` field (`Secret` in C# and Go) is a per-session credential in Claude Managed Agents, which is in beta on the Claude API and Claude Platform on AWS. In a self-hosted environment, sessions are claimed from a queue as work items, and each claimed item can carry this field. Anthropic issues the value for that one session. When it is present, the worker, meaning the process that runs the session's tool calls, authenticates with it. The worker also needs the secret to mount memory stores.